Keeping an end customer served through the Claude API while honoring their erasure request means the old record goes last. A fresh user profile has to exist first, and the customer's requests have to carry its ID, before you irreversibly delete the previous one. One condition adds an earlier step: when the customer gets zero data retention (ZDR) from you, review the platform's rules on replacing a user profile before you start. The final call, aimed at the old ID, is `DELETE /v1/user_profiles/{id}`.